**Q: Which methods does my raw video delegate need in the Zoom Video SDK for Linux 2.4.12? I only wrote the frame and status callbacks.**

You are missing one. The Linux guide in the Zoom plugin's video-sdk skill (partner-built/zoom-plugin in anthropics/knowledge-work-plugins) lists three methods for a subclass of `IZoomVideoSDKRawDataPipeDelegate`, the interface that receives raw video frames. The third, `onShareCursorDataReceived`, is required in SDK 2.4.12, and an empty `{}` body is enough.

```cpp
class VideoDelegate : public IZoomVideoSDKRawDataPipeDelegate {
    virtual void onRawDataFrameReceived(YUVRawDataI420* data) override { /* handle */ }
    virtual void onRawDataStatusChanged(RawDataStatus status) override { /* handle */ }
    virtual void onShareCursorDataReceived(ZoomVideoSDKShareCursorData info) override {} // REQUIRED in 2.4.12
};
```

The guide also warns that interface methods may be added or removed between SDK versions, so this list of three may differ in another release.